The GitHub repository anthropics/claude-code-playground is not accepting outside contributions yet. Its CONTRIBUTING.md gives the reason: the repository is a playground that the Anthropic DevRel team shares as-is, and the team says "we do not have the capacity to review outside changes." A pull request opened from outside Anthropic may be closed without review. Should the team accept one, the CLA check, which concerns the Contributor License Agreement, asks the contributor to sign first.